**Our store has grown to a lot of documents. Must I pull the whole list and filter by path on my side?**

The API can narrow the list for you. ListMemories, the Claude Managed Agents call that browses the text documents in a memory store, accepts two filters, `path_prefix` and `depth`. The endpoint is `GET /v1/memory_stores/{memory_store_id}/memories`, sent with the beta header `agent-memory-2026-07-22`.

Plan for a mixed result. Each returned item can be either a `Memory` or a `MemoryPrefix`, so the loop that consumes the list has to handle both types and cannot treat every entry as a document. The same call also accepts `view`, set to `"basic"` or `"full"`, which controls whether `content` is populated on the memories that come back.